**Q: New to deployment here. Why put my Claude Agent SDK app in a sandbox, and would I have to operate that sandbox myself?**

The Claude Agent SDK spawns a `claude` CLI subprocess that owns a shell, a working directory, and session files on disk. Running the SDK inside a sandboxed container gives you four things: process isolation, resource limits, network control, and an ephemeral filesystem.

You don't have to operate it yourself. A sandbox-as-a-service provider runs the infrastructure for you. Self-hosted options, such as Docker, gVisor, and Firecracker, give you software that you run on your own. Who runs the sandbox is one of the questions to answer when you choose a provider.